# Questions and answers: TypeScript SDK helpers and `schema_enforcement_failed`

On models later than Claude 5.5, the Claude API can stop a structured outputs response with `schema_enforcement_failed` when the output doesn't match the JSON schema.

**What does `client.messages.parse()` do in TypeScript?**
It raises `AnthropicError` if the JSON is cut short. A stream helper with an output format does the same. Python raises `pydantic.ValidationError` in these cases.

**Will the error say why the response stopped?**
No, it doesn't name the stop reason. Catch it, or call `client.messages.create()` and check the stop reason before parsing.

**How does a tool runner react?**
In TypeScript and Python, it doesn't run the tool calls left in the response, apart from some exceptions. With an output format, it can raise the error that `parse()` raises.

**Can the stop reason be produced on demand?**
Yes. Send a short prompt to a model that returns it, with this raw JSON schema:

```json
{
  "type": "object",
  "properties": {
    "next": { "$ref": "#" }
  },
  "required": ["next"],
  "additionalProperties": false
}
```

Every object needs another inside it, so a match is impossible. Set `max_tokens` to at least 1,024 (`maxTokens` in Java and PHP, `MaxTokens` in C# and Go), or that limit can end the request first.

**Does that test cover truncated JSON?**
It doesn't. With or without streaming, `content` has only thinking or nothing, which leaves cut-short JSON and strict tool calls unexercised.

**Is the schema safe to reuse, and is the test free?**
Recursive schemas are unsupported, and this accepted one is for the test only. Normal billing applies.